A warehouse-inventory assistant can delete stock records, and the operations lead wants a person to confirm each deletion first.

On the Claude API, use the manual agentic loop, where the application itself runs tools when `stop_reason` is `tool_use`. Gate inline: read the `tool_use` block, ask the person, and call the function only on approval. Return a `tool_result` with the matching `tool_use_id`.

Code already on the tool runner (beta), which executes functions automatically, gates by SDK:

- TypeScript (`runner.pushMessages`) and PHP (`$runner->pushMessages`): push the assistant turn plus a `tool_result` for every call. Pushing only the assistant turn lets the tools run.
- Java: `runner.setNextParams(...)`.
- Ruby: `runner.feed_messages` inside `each_message`; `max_iterations` doesn't count those turns.
- Python: `runner.append_messages` doesn't stop the function; call `runner.close()`, then `break`.
- C#: gate in `Run` and return a "user declined" result.
- Go: gate in the tool's handler.